**Q: We have an MCP server that's only reachable on our internal network. I was told a tunnel is the only way to let a Managed Agents agent use it. True?**

Not with a self-hosted sandbox. The MCP connector connects from Anthropic's side, so it needs an HTTP endpoint that Anthropic can reach, directly or through an MCP tunnel. Claude Managed Agents (beta) offers another route: wrap the server as custom tools.

Your worker becomes the MCP client, and you declare the server's tools on the agent as `custom` tools. The agent emits `agent.custom_tool_use`, the worker forwards the call, if it's allowed, to the server, and it posts the response as `user.custom_tool_result`. The server needs no inbound connectivity from outside your network. Anthropic still receives the tool definitions you declare, each call's input and the result your worker posts.